**Two listed payees and an email that favors one**

Your application keeps a list of payees and rejects anything else, and no tool output can defeat that check. An email returned by a tool could nevertheless nudge Claude toward one listed payee over another, or toward using an approved step at a different time. On Claude Platform, the way to shrink this exposure with async tools is to distrust every tool's output, state the origin of third-party text, and escape its angle brackets, skipping text that Claude needs verbatim. Some risk persists afterward.